**Q: How does lookup work in the cookbook's ContextualVectorDB? Does a repeated query get embedded again?**

A repeated query isn't re-embedded. In the Claude Cookbook contextual retrieval guide (September 13, 2024), the Python method `search(query, k=20)` first checks the `query_cache` dictionary. On a miss, it embeds the query with Voyage AI's `voyage-2` model and stores the vector there. It then scores every stored chunk embedding by dot product and keeps the best `k`:

```python
similarities = np.dot(self.embeddings, query_embedding)
top_indices = np.argsort(similarities)[::-1][:k]
```

Each hit comes back as a dictionary with `metadata` and `similarity` keys, with the highest similarity first. If the database holds no embeddings, `search` raises `ValueError("No data loaded in the vector database.")`, so load data before you query.